**How do I stop people signing in to Claude Code with the wrong claude.ai account?**

Deploy two managed settings: `forceLoginMethod` and `forceLoginOrgUUID`. Together they let you require that developers' claude.ai logins belong to the Claude for Enterprise organization where Zero Data Retention (ZDR) is enabled. This matters because ZDR covers only requests that authenticate into a ZDR-enabled organization, so a session opened with a personal account, or with another organization's API key, gets no ZDR coverage. If some developers use Claude Console logins, check how the two keys treat those before rollout. The Claude Code guide section "Restrict login to your organization" explains that case.